**Comparing three groups of tool names on the Claude marketplace's NetSuite listing**

The NetSuite listing in the Claude marketplace names 17 tools, and all 17 carry the prefix `ns_`. What follows the prefix varies. Nine of the tools, sorted here into three groups, show the differences.

| Group | Count | Tool names |
|---|---|---|
| SuiteQL tools | 2 | `ns_runCustomSuiteQL`, `ns_getSuiteQLMetadata` |
| Subsidiary, accounting and nexus tools | 4 | `ns_getSubsidiaries`, `ns_getAccountingBooks`, `ns_getAccountingContexts`, `ns_getNexusIds` |
| App tools | 3 | `ns_selector_app`, `ns_report_filters_app`, `ns_prompt_library_app` |

The SuiteQL group consists of the two tools with "SuiteQL" in their names. It mixes verbs: one name starts with "run" after the prefix and the other starts with "get".

In the second group the verb never changes. All four names begin `ns_get` and end in a plural: Subsidiaries, AccountingBooks, AccountingContexts and NexusIds. Two of the four share the word "Accounting" and differ only in the last word, Books or Contexts.

The app group departs from both. Its three names are lowercase throughout, separate their words with underscores and finish with `_app`. None of them opens with a verb such as "get" or "run", whereas the six names in the other two groups do, and those six mark later words with capital letters, as in `ns_getNexusIds`.

Together these groups hold nine of the 17 tools on the NetSuite listing.